Nadia builds web servers and keeps `DEBUG=express:*` in her shell profile. When Claude Code misbehaves, she wants detailed logs, and she wonders whether her existing setting already produced some.

It did not. Claude Code enables debug mode only when `DEBUG` holds one of four truthy values: `1`, `true`, `yes`, or `on`. Namespace patterns set for other tools, like `express:*`, do not trigger it. To get logs, Nadia sets the variable before launching:

```bash
export DEBUG=1
claude
```

This is equivalent to launching with the `--debug` flag, so `claude --debug` gives her the same result while leaving her `express:*` value untouched. Claude Code writes debug logs to `~/.claude/debug/<session-id>.txt`, or to the path set by `CLAUDE_CODE_DEBUG_LOGS_DIR` when that variable is defined.